**Building a planner that hands work to exactly one agent type**

Suppose you have created a worker agent in Claude Managed Agents (beta) and want a tool-less planning agent that sends all of its tasks there. Reference the worker by ID, enable subagents, and shut off the two other routes for handing out work: agents the planner defines itself and server-run workflows. With the Anthropic Python SDK, you leave `tools` out of `client.beta.agents.create` and supply these settings as the `multiagent` argument, using the type `multiagent_20261001`.

```python
# client = anthropic.Anthropic(); worker is the existing worker agent
team = {
    "type": "multiagent_20261001",
    "subagents": {
        "type": "enabled",
        "inline_agents": {"type": "disabled"},
        "predefined_agents": [{"type": "agent", "id": worker.id}],
    },
    "workflows": {"type": "disabled"},
}

orchestrator = client.beta.agents.create(
    name="search-orchestrator",
    model="claude-fable-5-1",
    multiagent=team,
    system="You are coordinating a team of search workers.",
    betas=["managed-agents-2026-04-01"],
)
```